One side effect of the autonomy block deserves testing. The block is system prompt text for Claude Fable 5.1, starting "You are operating autonomously.", that tells the model to proceed with requested work without asking permission. It can also make the model less likely to ask what the user meant when a request is ambiguous. Developers should check this trade-off on their own tasks to see whether the drop in clarifying questions is acceptable for their product.